**Adding rules to the Claude Code prompt without losing anything**

To give a Claude Agent SDK agent extra instructions from code while keeping the tool guidance and built-in safety of the Claude Code system prompt, add text after the preset rather than replacing it. Nothing can be removed this way; you can only add. The mechanism is the `append` field on the `claude_code` preset, written `systemPrompt: { type: "preset", preset: "claude_code", append: "..." }` in TypeScript. In Python it looks like this:

```python
from claude_agent_sdk import ClaudeAgentOptions

options = ClaudeAgentOptions(
    system_prompt={
        "type": "preset",
        "preset": "claude_code",
        "append": "Write commit messages as: <ticket id>: <summary>. Add no trailers.",
    }
)
```